**Our chat and Cowork numbers dipped right after people got the version of claude.ai chat with Cowork built in. Did usage really fall, and will my history get rewritten?**

That dip can be pure reclassification. The experience is called Chat and Cowork unified. Once a user begins using it, the Claude Enterprise Analytics API takes their usage out of the chat and Cowork figures and reports it in the Chat and Cowork unified figures. History stays put: usage from the days before that user started remains under chat or Cowork. The move doesn't alter organization-wide figures such as total token usage, total cost, and overall active user counts. To tell a real decline from a shift between products, compare those organization-wide figures across the same period.